# How to fill `egress.clusterCIDRs` before the first session

This procedure is for operators who run Claude Managed Agents self-hosted sandboxes on Kubernetes through the `cma-sandboxes` Helm chart with the default `egress.mode: publicInternet`.

**1. Know what is already blocked.** The `cma-sandbox-internet` policy permits all outbound IPv4 traffic apart from 10/8, 172.16/12, 192.168/16, 100.64/10 and the link-local range where the cloud metadata server sits. The `cma-sandbox-baseline` policy permits DNS and accepts inbound traffic from the dispatcher only. With `platform: gke`, the chart also denies `gke.serviceCIDR`, by default 34.118.224.0/20, the Service range that new GKE clusters get, which is public address space. The sandbox template switches off the controller's own managed policy, so nothing else shapes egress.

**2. Find the cluster's API endpoint.**

```sh
# GKE: prints the address
gcloud container clusters describe CLUSTER --format 'value(endpoint)'
# EKS: prints a URL
aws eks describe-cluster --name CLUSTER --query cluster.endpoint
```

On EKS, resolve the URL's host name and list every address it returns.

**3. Write the list.** Enter the endpoint as a `/32`, then add each pod, service or node range of yours that lies outside the blocked ranges. Sandbox nodes must not carry public addresses, so use a private cluster or private node pool, or else add their range here too.

```yaml
egress:
  clusterCIDRs:
    - 203.0.113.10/32        # the cluster's API endpoint
```

`egress.clusterIsPrivate: true` replaces the list only when the endpoint and all those ranges already fall inside the blocked ranges.

**4. Do not count on the start-up check to catch gaps.** The sandbox's worker container tests at start whether it can reach the cloud metadata address or the cluster's API Service address, and it refuses to run if either connects. It tests neither the control plane's own endpoint nor your other ranges.